**When is a pause not enough? I'm writing our on-call runbook for self-hosted Claude Managed Agents and need clear triggers for stopping a sandbox by hand.**

Put two triggers in the runbook. The first is suspicion: if anyone believes that the sandbox is compromised, stop it manually. The second is a timer: if the session still shows `pausing` after a minute, stop the sandbox manually.

The reason belongs in the runbook too. Compromised code can freeze its worker and keep running, and while it runs it still has the sandbox's network access. In that situation a pause can leave the code active. Either trigger alone is enough to act on, so the on-call engineer doesn't have to wait for both.